A fixed address such as `agenda://spring-workshop` ties an MCP resource function to one piece of data. In an example built with version 2 of the MCP Python SDK, the function `spring_workshop_agenda` returns the spring workshop's agenda and nothing else. Developers who want people to attach the agenda of a different event would write a second function and give it an address of its own.